Protecting worker privacy, staying opt-in, and remaining governed by workers were three requirements set for an AI tool serving nannies, cleaners and home care workers. Alongside them stood the ideas, as Alistair Stephenson reported them, that AI has to improve the quality of work rather than degrade it and that human-centered care belongs at the heart of everything. A national assembly of the National Domestic Workers Alliance, where Stephenson is Chief Strategy and Impact Officer, ratified these principles ahead of Ask Aya.